Hannah, an infrastructure architect at a retailer, runs Claude Code on Amazon Bedrock and gets one combined bill. Her idea is to hand each developer a separate key, send everything through a middle layer, and add up spending by key. A colleague suggests an open-source project he read about.

What she describes is an LLM gateway, one of three ways to attribute Claude Code costs per user on Amazon Bedrock, Google Cloud's Agent Platform, and Microsoft Foundry. All Claude Code traffic is routed through a proxy, and the proxy tracks spend per key.

Several large enterprises reported using LiteLLM, an open-source tool that tracks spend by key, for this purpose. Hannah should weigh two warnings before adopting it: LiteLLM is unaffiliated with Anthropic, and it has not been audited for security. The other two options are OpenTelemetry export and a self-hosted Claude apps gateway.